**Since Claude for Financial Advisors has a rebalance skill, I assume it will tell me the right allocation for a client and rank the funds. Correct?**

That assumption is mistaken. According to Anthropic's disclosure, the plugin supports professional workflows but provides no investment advice, personalized recommendations, suitability determinations, portfolio allocations, target prices or rankings. It also offers no recommendations regarding any security, investment, financial product, transaction, counterparty or strategy. The `/portfolio-rebalance-review` skill drafts a tax-aware rebalance plan for the advisor to evaluate, along with a memo documenting the advisor's rationale. Claude gathers, organizes, summarizes, compares and presents information, and the advisor exercises judgment, makes the recommendation and gives the advice.